**History management and preserved thinking**

History management means any code path that shortens, summarizes, reorders or rewrites messages already sent to the Claude API. Examples are sliding windows, keep-last-N, client-side summaries, "micro-compaction" of old tool results, media caps, and context-length recovery after an error. These can break preserved thinking, the check on models such as Claude Fable 5.2, Claude Mythos 5.1 and Sonnet 5.5+ that binds each `thinking` block to every message before it. When reviewing summarization code, note whether any turns are replayed verbatim after the summary, since that determines which fix applies.